A former avionics programmer, now teaching a software engineering course, gets a question from a student: if aircraft software is built so carefully, why isn't everything else? Anthropic's July 21, 2026 article on Datadog's Temper offers an answer he can bring to class. Temper is Datadog's kernel that verifies agent-written specifications and deploys the systems they describe, and the idea behind it is that each artifact should be small enough to fit in a person's head.

The article says high-assurance software, such as aviation and financial systems, has been built this way for decades. The obstacle was cost: achieving that rigor with humans was too expensive for general software until agents entered the picture. The instructor can present Temper as an old discipline of small, comprehensible pieces, applied to ordinary software with agents producing the specifications.